Running Claude Code in auto mode, Samir sees an action get denied and Claude move on. He wrote a script that reacts to the denial and exits with code 2 and a message on stderr, hoping to change what happens next. It has no effect.

His script is a `PermissionDenied` hook, the event for auto-mode denials. Claude Code ignores that hook's exit code and stderr because the denial already occurred.

JSON output is the channel that works. The hook can exit 0 and print a JSON object with `hookSpecificOutput.retry: true`, that is, `retry` set to `true` inside the nested `hookSpecificOutput` object. This tells the model that it may retry. There is one exception: Claude Code ignores `retry: true` for no-verdict denials.